**"Query logs in plain English" with Claude Code**

"Query logs in plain English" is a Claude Code prompt library entry. You describe the data you want, and Claude Code writes the query, runs it, and reports what stands out:

```text
show me all failed logins for the auth service over the past 24 hours. write the query, run it, and tell me what stands out
```

This needs setup beforehand: your data warehouse or log store must be added as a claude.ai connector or MCP server.